**Q: Compliance API Activity Feed on Claude Platform on AWS: available or not? And which permission?**

Available. The Activity Feed, part of the Compliance API, came to Claude Platform on AWS on June 9, 2026. You read it with this request:

```
GET /v1/compliance/activities
```

On Claude Platform on AWS, the call is authorized through IAM, and the action to grant is `ListComplianceActivities`. Add that action to the policy of whichever role or user reads the feed. If a call to this endpoint is rejected for lack of permission, check that policy for `ListComplianceActivities`.